You can know which tool Claude is calling before any of its arguments have streamed. A Messages API stream announces the call first, giving the tool name (such as `get_weather`) and a call ID (such as `toolu_01T1x1fJ34qAmk2tNTrN7Up6`), with `input` set to `{}`. Reading `input` at that moment yields nothing useful, since the real values follow in delta events. The announcement is the `content_block_start` event whose `content_block` has the type `tool_use`.